**`ai-search-surface-inventory`**

In the AI Search & SERP plugin by Automations.app, listed on the Claude marketplace, the `ai-search-surface-inventory` skill classifies AI search and answer surfaces, the places and forms in which search and answer content appears. It distinguishes five types: generated answers, ordinary snippets, cited sources, linked references and conversational follow-ups. The skill is one of 12 independent skills that the plugin bundles.